**Our identity provider issues eight-hour JWTs. Can I use one as my client assertion for Claude Platform OAuth?**

Not under the default limit. The client assertion is the JWT that authenticates your app to `auth.claude.com`, and in Claude Platform OAuth (beta) its `exp` can be no later than your issuer's maximum lifetime after `iat`. That lifetime is 1 hour by default.

Five claims are required:

- `iss`: your identity provider's issuer URL, exactly as registered through Workload Identity Federation.
- `sub`: your back end's subject, matching the app's subject pattern if its settings have one.
- `aud`: exactly one audience, the value in your app's settings.
- `iat`: when the identity provider issued the JWT.
- `exp`: the expiry time.

This pair gives a five-minute lifetime:

```json
{ "iat": 1791230000, "exp": 1791230300 }
```